**Q: I have a pile of ideas for cutting wait time in our Claude API pipeline. Is there a way to sort them into categories?**

Sort them by which part of the task's time they reduce. There are five ways to shorten a task:

1. **Fewer calls** to the model.
2. **A shorter time to first token**, the delay before a response starts.
3. **Fewer output tokens.** Thinking tokens count here, whether or not they are displayed.
4. **Faster output**, meaning more tokens per second.
5. **Less time outside the model**, such as tool execution, queues and your own processing.

They follow from the approximation task time = calls × time to first token + output tokens ÷ output speed + everything else. Each idea should map to at least one term, and its real effect still needs measuring on your workload.